**Q: I manage our Anthropic organization with Terraform. How can I get a list of the External Storage entries we already have?**

Use the `anthropic_beta_external_storages` data source in the Anthropic Terraform provider. It lists External Storage entries and returns them in `items`, a read-only list of attributes with one element per entry. The provider's only official source address is `anthropics/anthropic`. It is in public beta, so breaking changes may require updates to your configuration.

```hcl
data "anthropic_beta_external_storages" "all" {}

output "storage_ids" {
  value = data.anthropic_beta_external_storages.all.items[*].id
}
```

Since `items` is read-only, you reference it elsewhere in your configuration, as the output above does, and you never assign it in the data block.